Articles untouched for 6+ months get flagged in a monthly stale content check, and articles with low helpfulness ratings or high bounce rates surface in a monthly analytics review. On a quarterly rhythm, a gap analysis finds the top ticket topics that still lack a knowledge base article, while the support team's accuracy audit goes over the articles with the most traffic. These four recurring tasks belong to the maintenance cadence in `/kb-article`, a skill of the customer-support plugin in Anthropic's knowledge-work-plugins repository.